**Q: Our employees' personal iPhones aren't enrolled in Intune at all; we only do app protection. How do I deploy Claude to them?**

You don't have to add or assign the app in Microsoft Intune. On personal devices that aren't enrolled, employees install Claude for Intune (the managed Claude iOS app for Enterprise plan organizations) from the App Store, where it is named "Claude Intune", and sign in with "Continue with Microsoft". Your Intune app-protection policy applies once they've signed in. Create that policy first, since employees without one are signed out right away.

Listing the app in Company Portal as well is optional. To do that, add it as an iOS store app and assign the user group as "Available with or without enrollment".